Giving one team a Linear MCP server and another team a Jira one is the point at which flat attributes stop being enough for the Claude Office add-in. Swapping `gateway_token` per user, rotating tokens or overriding a region suits extension attrs, and for the `gateway_token` case they are less work. Anything structured, including `mcp_servers` and `skills`, calls for the HTTPS service that the claude-for-msft-365-install plugin's guide names the bootstrap endpoint.